**`GET /v1/files/{id}/content` for skill-generated files**

`GET /v1/files/{id}/content` is the Files API endpoint that downloads a file by its ID. It is how output from Agent Skills on the Claude Messages API is retrieved: a generated `.pptx` or `.xlsx` is written inside the container, and the response supplies one file ID per file. Put that ID in place of `{id}`, or make the equivalent SDK call in Python:

```python
client.files.download(file_id)
```